When a law student has no brief format on record, the layout used is a Markdown heading with the case name and cite, then eight labeled parts: Court (court and year), Facts, Procedural posture, Issue, Holding, Reasoning, Rule and Notes. The last of them carries these prompts:

```markdown
**Notes:** [Dissent worth knowing? Distinguishable on these facts? How
professor emphasized it?]
```

This layout is the default template of `/law-student:case-brief`, a skill in Anthropic's claude-for-legal law-student plugin.